**Which models a gateway user sees in Claude Code**

The list in the Claude Code model picker depends on who is signed in when an organization runs its own Claude apps gateway: the entries come from that developer's `availableModels` allowlist. Two other behaviors begin with the same sign-in. Telemetry from the session goes to the collector that the organization operates, and the organization's managed settings take effect when Claude Code starts and are then refreshed every hour.